**My agent references a skill by GitHub URL with a branch name in it. The branch has new commits, yet `ant apply` isn't picking them up. Why?**

The skill is pinned. When an agent file references a skill with a URL of the form `https://github.com/<owner>/<repo>/tree/<branch>/<dir>`, the `ant` CLI's `ant apply` resolves it to a commit and records that commit in the lockfile, `claude-lock.json`. Later runs stay on the recorded commit even as the branch moves.

To move forward, pass `--upgrade`, which re-resolves skills referenced by GitHub URL:

```bash
ant apply --upgrade
```

Commit the updated lockfile afterward. For a private repository, set `GITHUB_TOKEN`.